**Q: Can I see a tool call's arguments while Claude is still writing them? And can I parse them right away?**

Yes to the first, and not reliably to the second. With streaming on the Claude API, a reply's tool calls arrive one after another, and your agent loop can start each tool as soon as its call has arrived. Fine-grained tool streaming goes a step further and streams each tool's input as it's written. The catch is that the input may not be valid JSON until it's complete. Code that parses the partial input has to expect failures, and anything that needs valid JSON should wait for the full input.